A developer whose Claude API request is refused may want a different model to attempt it without the application sending a second call. Claude Platform can perform that retry itself: the refused request goes to another model during the original API call, and a single response comes back to the application. The feature that provides this behavior is server-side fallback, which is currently in beta.